Firmware release notes at a drone manufacturer are assembled by a Rust build tool, and the developer wants Claude Opus 4.6 on Amazon Bedrock to tidy them up. The build machine has no AWS role, only a token issued to the team.

Anthropic's Rust SDK accepts that bearer token in place of AWS credentials. Start from `bedrock::ClientBuilder::from_env()`, then chain `.auth(...)` for the token and `.region(...)` for the region.

```rust
use anthropic::{
    platforms::bedrock,
    types::messages::{MessageCreateParams, MessageParam},
};

#[tokio::main]
async fn main() -> anthropic::Result<()> {
    let client = bedrock::ClientBuilder::from_env()
        .auth(bedrock::Auth::ApiKey("your-bearer-token".into()))
        .region("us-west-2")
        .default_header("anthropic-version", "bedrock-2023-05-31")
        .build()?;

    let params = MessageCreateParams::builder()
        .model("us.anthropic.claude-opus-4-6-v1")
        .max_tokens(1024)
        .messages([MessageParam::user("Hello!")])
        .build();
    let message = client.messages().create(params).await?;
    println!("{}", message.text());
    Ok(())
}
```

The `.default_header("anthropic-version", "bedrock-2023-05-31")` line is required for models numbered 4.6 or lower on the `bedrock-runtime` endpoint, which includes the model here. The request goes out with `client.messages().create(params).await?`.